For a quick brainstorm on brand names, the developer of a small-business naming tool wants a talk-only run with no tools at all. Sending an empty tool list works for one agent but returns a 400 error for another.

The second agent has skills. In Claude Managed Agents (beta), skills require the `read` tool, so an `agent_with_overrides` object (per-session changes to an agent) cannot clear `tools` while the session's effective `skills` is non-empty. With no skills in effect, either `null` or an empty array clears `tools`. Because the check looks at the effective value, clearing both in one Python call resolves it:

```python
session = client.beta.sessions.create(
    agent={
        "type": "agent_with_overrides",
        "id": agent.id,
        "skills": [],
        "tools": [],
    },
    environment_id=environment.id,
)
```

If the agent has MCP servers, they are inherited here because `mcp_servers` is omitted. On Amazon Bedrock, most session samples need changes.